Which model wrote this patch explanation? A game-modding assistant stores the answer next to each streamed reply, and so far it has simply copied the `model` value from its own request. Since the app uses server-side fallback (a Claude API beta, header `server-side-fallback-2026-07-01`, that retries refused requests on another model in the same call), that value can be wrong.

One variable solves it. Set it from `message.model` in the `message_start` event, then overwrite it with `to.model` every time a `fallback` content block starts. That block marks a handover between models. In Python:

```python
model = None
for event in stream:
    match event.type:
        case "message_start":
            model = event.message.model
        case "content_block_start":
            block = event.content_block
            if block.type == "fallback":
                model = block.to.model
```

After the stream, `model` names the model that answered, unless the stop reason is `refusal`, in which case none did.